**Serving `marketplace.json` from a shared file host**

A `url` plugin marketplace in Claude Desktop on 3P needs `manifestSha256` as its pin before the entry installs plugins automatically if the address is on any of these domains or their subdomains: `amazonaws.com`, `amazonaws.com.cn`, `bitbucket.io`, `cloudfront.net`, `codeberg.page`, `core.windows.net`, `digitaloceanspaces.com`, `firebaseapp.com`, `github.io`, `githubusercontent.com`, `gitlab.io`, `googleapis.com`, `jsdelivr.net`, `netlify.app`, `pages.dev`, `r2.dev`, `unpkg.com`, `vercel.app`, `web.app`, and `workers.dev`. Together, these twenty domains form the file hosts on Claude Desktop's public-host list.